**Worked example: one run of business-pulse with two tools failing**

This walk-through follows the instructions that the business-pulse skill in Anthropic's small-business plugin gives Claude. The skill delivers a "pulse," a briefing on the owner's business. Suppose that QuickBooks and Gmail both fail during the run.

**The request.** The owner writes, "catch me up on the business." The skill has Claude dispatch all of its tool calls at once, in parallel, and present the pulse in a single response.

**QuickBooks comes back empty.** Claude is told to leave the Cash section header in place and to write this under it:

```
n/a — QuickBooks unavailable (sync error or auth required)
```

The appendix of the pulse gets a matching note:

```
Sources unavailable: QuickBooks — returned empty response
```

With the gap stated openly, the owner can choose between reconnecting QuickBooks and going ahead with a partial pulse. The same handling applies when QuickBooks returns an error.

**Gmail returns an auth error.** Here the skill has Claude carry on without the Watch List section, leave every other section as it would have been, and add this line to the appendix:

```
Gmail — auth error; Watch List unavailable this run
```

The aim is an owner who is informed and not alarmed.

**The close.** Claude does not post anything to Slack on its own. It ends with a question such as "Want me to post this to Slack? If so, which channel?" A Slack write happens only after the owner gives a specific "yes + channel name," and Claude is never to assume one. Other people can see Slack channels, so an automatic post could embarrass the owner, spam a team or put the financial data in front of everyone on it.